A typo, `othr-ws` for `other-ws`, sits in two scripts for a quiz-night question generator. One script fails outright while the other runs, and Callum can't see why.

The difference is how each script names the profile, the stored sign-in that the `ant` CLI uses. With the latest version of `ant`, and with no key or token piped to the command, a profile that doesn't exist is handled like this:

```bash
# Fails: --profile names a profile that doesn't exist
ant --profile othr-ws models list

# Fails unless ANTHROPIC_API_KEY or ANTHROPIC_AUTH_TOKEN is set
ANTHROPIC_PROFILE=othr-ws ant models list
```

Callum has `ANTHROPIC_API_KEY` exported, so the second script's requests used that key rather than any profile. Running `ant profile list` shows the profile names that exist, and he corrects the spelling in both scripts.